**Color in the Claude Code status line. Possible?**

Yes, and it comes from your script's output. The status line is the customizable bar at the bottom of Claude Code, and it displays whatever your configured script prints to stdout. That output isn't limited to plain text: include ANSI escape codes and the text is colored. The code `\033[32m`, for example, gives green.

There is one condition. Your terminal must support ANSI escape codes for the colors to show. A typical use is a color-coded bar for context window usage, or git status information picked out in color.